# Three Claude Code metrics and what their attributes mean

Claude Code can export OpenTelemetry metrics, which are time series tagged with attributes for grouping and filtering. Three of them cover token consumption, edit permissions and working time. Each one also carries the standard attributes shared by all Claude Code metrics.

**Tokens.** `claude_code.token.usage` rises for the same requests as the cost counter, `claude_code.cost.usage`. Its attributes are `type`, `model`, `query_source` (the category of subsystem that issued the request), `effort` and `speed`. The `speed` attribute reads `"fast"` for a fast mode request and is missing otherwise. Six more attributes say which agent, skill, plugin or MCP server was involved: `agent.name`, `skill.name`, `plugin.name`, `marketplace.name`, `mcp_server.name` and `mcp_tool.name`. They are defined and redacted as they are on the cost counter.

**Edit permissions.** `claude_code.code_edit_tool.decision` counts permission decisions for the Edit, Write and NotebookEdit tools. A person doesn't have to make the choice, since decisions by a permission mode, a rule or a hook are counted too. One exception matters: most Edit and Write calls refused by a `Read` or `Edit` deny rule leave the counter unchanged. Each data point has these attributes:

- `tool_name`: `"Edit"`, `"Write"` or `"NotebookEdit"`
- `decision`: `"accept"` or `"reject"`
- `source`: `"config"`, `"hook"`, `"user_permanent"`, `"user_temporary"`, `"user_abort"` or `"user_reject"`
- `language`: the edited file's language, for example `"TypeScript"` or `"Markdown"`, or `"unknown"` when the extension isn't recognized

**Active time.** `claude_code.active_time.total` accumulates while the user types a prompt in the terminal and while the CLI processes work in the main conversation. Keyboard interaction is tagged `type` `"user"`. Tool execution and AI responses are tagged `"cli"`.